By default, results of a pull request evaluation land in `./eval_results`, and cloned git repositories are stored under `~/code/audit`. Someone using the SAST (Static Application Security Testing) Evaluation Tool from Anthropic's anthropics/claude-code-security-review repository can move the results with `--output-dir PATH` and the clones with `--work-dir PATH`. Detailed progress becomes visible when `--verbose` is added. All three flags belong to the `claudecode.evals.run_eval` command, as in this example that changes both directories for a placeholder PR:

```bash
python -m claudecode.evals.run_eval example/repo#123 --output-dir PATH --work-dir PATH
```